To see which effort level you've set in Claude Code, look in two places. Right after a change, the footer briefly displays the new level; seeing it there doesn't prove Claude has switched, since it might be finishing work at the old one. The other place is the session header, where text like "with low effort" comes from your effort setting or from the model's default.